You can change what Claude Code's auto mode classifier trusts, allows or blocks without editing JSON by hand. In a CLI session, run `/permissions` and select the **Auto mode** tab, where both the classifier rules and the `environment` entries (your trusted infrastructure) can be read and edited. If auto mode isn't available to the session, that tab doesn't appear. The desktop app's version of `/permissions` lacks the tab as well.